**Design note: one more planning cycle on Claude Opus 4.8**

A team that summarizes support tickets through the Claude API has to decide whether to keep `claude-opus-4-8` for now or move to Claude Opus 5.6, the current Opus model. Claude Opus 4.8 is a legacy model that is still available, and Anthropic suggests considering the migration. The decision depends on three inputs, each with its own reference.

*Time remaining.* Claude Opus 4.8 was released on May 28, 2026. Its status is Active (legacy), and its retirement will come no sooner than May 28, 2027. The team tracks these commitments on the Model deprecations page, https://platform.claude.com/docs/en/about-claude/model-deprecations, which gives the lifecycle status and retirement commitments of every Claude model. The same page therefore serves for the candidate replacement.

*Cost.* Base prices per million tokens (MTok) are $5 for input and $25 for output on Claude Opus 4.8, against $4 and $20 on Claude Opus 5.6. Base prices are only part of the comparison, because Batch API requests are 50% off and prompt caching has separate rates. A cache read costs 10% of the base input price on Claude Opus 4.8 and 5% on Claude Opus 5.6. The complete price list, with batch discounts and prompt caching rates, is the Pricing page at https://platform.claude.com/docs/en/about-claude/pricing.

*Safety record.* A reviewer who asks how the model was evaluated is pointed to the Claude Opus 4.8 system card at https://www.anthropic.com/claude-opus-4-8-system-card. That document records the safety evaluations and deployment decisions for this model, and it is hosted on anthropic.com rather than among the Claude Platform documentation pages.

*Decision.* The team stays on Claude Opus 4.8 this cycle, schedules a trial of Claude Opus 5.6, and rereads the Model deprecations page at each planning review.